86,400 seconds is the limit an Anthropic federation issuer needs before it accepts tokens from an Azure managed identity. Azure gives those tokens a span of as much as 24 hours from `iat` to `exp`. An issuer still on the 1-hour default, or on the `7500` set by the Claude Console's **Connect workload** wizard, rejects them, and the Claude API's Workload Identity Federation exchange fails. A longer accepted lifetime also keeps a leaked Entra token exchangeable for longer. The field to raise to `86400` is `max_jwt_lifetime_seconds`.